At a company selling a Claude-based coding assistant, staff also use Claude to draft their own release notes. The request wrapper demands a customer ID on every call, so a developer is tempted to borrow the ID of a large client just to get the internal job running.

For a platform that offers Enterprise Frontier Safeguards (EFS), Claude Platform gives such traffic its own route. Requests for the platform's own use go through its internal organization, and they carry no user profile ID.

The fix is a separate path in the wrapper. Customer requests keep sending the customer's user profile ID in the `anthropic-user-profile-id` header through the workspace that fits that customer. The release-notes job goes through the internal organization and leaves that header off.